**One evening's maintenance log: a new proxy for self-hosted Claude Managed Agents on Kubernetes**

A team on release 0.16.0 is preparing to upgrade and is putting a different proxy between its dispatchers, which manage sandboxes, and its server. It runs two environments, in the namespaces `cma` and `cma-staging`.

**19:00.** Copied the firewall's `/cma-onprem/` rules to `/cma-server/`, because the new release calls that path. Kept the originals for old sandboxes and the server's console.

**19:20.** Ran "Stop running work" through step 3. Clients, our own workers, dispatchers, and sandboxes are down; the servers remain running. The stop comes first because a dispatcher whose proxy or `ANTHROPIC_BASE_URL` changes while it runs can delete sessions' files.

**19:45.** Set up the proxy and read a session through it. The request failed, so we paused, fixed the proxy, and retried until it returned `200`.

**20:10.** Wrote the dispatcher settings into the sandbox values files for the old release and the new one. Applied them with the 0.16.0 chart, since that release is running, and resolved a `.spec.replicas` conflict.

**20:25.** Settings applied. Started one dispatcher per environment:

```bash
kubectl -n cma scale deployment cma-dispatcher --replicas=1
kubectl -n cma-staging scale deployment cma-dispatcher --replicas=1
```

**20:30.** Started our own workers and clients.

**Open item before the upgrade.** Check the route to the inference provider for the four conditions that can break model calls: a proxy adding `cache_control`, a proxy filtering Claude API requests, and an `anthropic-messages` model gateway rejecting either streaming or web tools.